**`client.beta.organization`: groups, roles, plugins, marketplaces and Academy**

`client.beta.organization` is the beta namespace of the Anthropic Python SDK that holds organization methods for RBAC (role-based access control) groups, RBAC roles, plugins, plugin marketplaces and Academy enrollments. These methods call endpoints whose paths begin with `/v1/organizations/`. Each `list` method for these resources returns a `SyncPageCursor` typed by its item, such as `SyncPageCursor[BetaRBACGroup]`. Below, `client` is an SDK client and `params` holds the request parameters.

```python
groups = client.beta.organization.rbac_groups.list(**params)  # SyncPageCursor[BetaRBACGroup]
plugins = client.beta.organization.plugins.list(**params)     # SyncPageCursor[BetaPlugin]
```